A running-coach app on Claude Opus 5.5 attaches the day's pace data to each runner's message just before sending it, but saves only what the runner typed. The second question in a chat can fail with a 400 error.

Claude Opus 5.5 has preserved thinking, and the Claude API's prefix check can fail when an earlier message has changed. Because the pace data was never saved, the next request sends something different before the same thinking. Any context that application code adds to a message has to be stored with that message, so the app now saves the full message as sent:

```json
{
  "role": "user",
  "content": [
    { "type": "text", "text": "Today's run: 8 km at 5:40 per km." },
    { "type": "text", "text": "Was that too fast for a recovery day?" }
  ]
}
```

Words the runner types while Claude is in a tool loop are added to the user message.